**Q: `/autocompact 200` gives me 200K in Claude Code, so `CLAUDE_CODE_AUTO_COMPACT_WINDOW=200` does the same thing, yes?**

No, the two parse numbers differently. The command treats a bare `200` as 200,000 tokens, while the environment variable reads an unsuffixed number literally, so `200` means 200 tokens.

Write the full count to set a 200K compaction threshold:

```bash
CLAUDE_CODE_AUTO_COMPACT_WINDOW=200000
```

On Claude Code v2.1.304 or later, the variable also understands `k` for thousands and `M` for millions, so `200k` and `1M` are valid:

```bash
CLAUDE_CODE_AUTO_COMPACT_WINDOW=200k
```

For earlier versions, use the plain number.